Calling a list method such as `client.models().list(...)` in the beta Anthropic Rust SDK gives back one page of Claude API results, which may not be the complete list. To go through every item without fetching the later pages yourself, let the SDK load them on demand:

```rust
let mut models = client.models().list(ModelListParams::new()).auto_pager();
while let Some(model) = models.try_next().await? {
    println!("{}", model.id);
}
```

The `while let` loop receives individual models rather than pages. The method that adds this behavior to the list call is `auto_pager()`.